When a scientist wants Claude to do part of their work the way they would do it, the method can be written down as instructions that Claude opens once a matching job comes up. The match between the job and the instructions is what prompts Claude to open them. Such a set of written instructions is called a skill, the term taught in AI Fluency for Scientists (beta) on Claude Academy.